Who changes an agent's definition, and who starts its sessions? The recommended Claude Managed Agents workflow gives these tasks different owners. Application code, such as a program using the TypeScript SDK, starts sessions with an agent ID it has stored, and this side is called the data plane. Creation and updates of agents and environments go through `ant apply` in the `ant` CLI, the side known as the control plane.